Private to the author is the default setting for the web pages that Claude Code generates from a session. Anthropic applied that default to every such page, whether it holds a pull request walkthrough, a system explainer, a dashboard or a release checklist. These pages are Claude Code artifacts, a feature whose beta Anthropic announced on June 18, 2026.